**`vault_not_found_error`, `vault_archived_error` and `refusing to apply`**

`vault_not_found_error` or `vault_archived_error` in the output of `runs.py`, part of the Sentry triage quickstart (`anthropics/claude-quickstarts`), means the vault was deleted or archived while the deployment still references it. Recovery has three steps: create a replacement vault, add the credential and update the deployment's `vault_ids`, then unpause, since the failure paused the deployment.

```bash
ant apply --force --yes vaults
./agents/setup.sh
ant beta:deployments unpause --deployment-id $CLAUDE_DEPLOYMENT_ID
```

`ant apply` prints `refusing to apply` when a resource in `claude-lock.json` was changed, archived or deleted in the Console. `--force` overwrites the edit or creates a replacement.